**Meeting SDK Web 3.x and Video SDK 1.8+ compared: what changed in the code**

The SDK Upgrade Guide in the partner-built Zoom plugin (Anthropic's knowledge-work-plugins repository) shows one new requirement for each of Zoom's two SDKs. The Meeting SDK change concerns initialization, and the Video SDK change concerns rendering.

In Meeting SDK Web 3.x, code imports `ZoomMtgEmbedded`, creates a client and must initialize it before joining a meeting:

```javascript
import ZoomMtgEmbedded from '@zoom/meetingsdk/embedded';

const client = ZoomMtgEmbedded.createClient();

await client.init({
  zoomAppRoot: document.getElementById('root'),
  language: 'en-US'
});
```

In Video SDK 1.8+, rendering video takes two steps. Video is started first and then rendered to a canvas for a given user, with width, height, x, y and quality as the remaining arguments:

```javascript
await stream.startVideo();
await stream.renderVideo(
  document.querySelector('#video-canvas'),
  myUserId,
  1280, 720, 0, 0, 3  // width, height, x, y, quality
);
```

The guide's table of deprecated methods has a row matching each of these changes, plus a third row for Meeting SDK 2.x.

| Old method | Replacement | Version |
|---|---|---|
| `ZoomMtg.init()` | `client.init()` | Web SDK 3.x |
| `startVideo()` | `startVideo()` + `renderVideo()` | Video SDK 1.8+ |
| `getMeetingUUID()` | Use webhook payload | Meeting SDK 2.x |

A changed initialization flow is the first item on the guide's breaking-changes checklist for major version upgrades. The other items ask whether the authentication method, the event names or signatures, the required permissions or the minimum platform version changed, and whether new headers (COOP/COEP) are required.